Ingrid, a platform engineer, has to package several skills, a few hooks and an MCP server for her department's Claude Code users. She once built a one-skill example by hand, but this job is bigger and she would like help with the structure and the checking.

Anthropic's `plugin-dev` plugin suits larger plugins like hers. She installs it from the `claude-plugins-official` marketplace. It adds skills and agents to Claude Code for writing components such as skills, hooks and MCP servers, and for validating the finished plugin. After installing it, she runs its command followed by a description of what she wants:

```text
/plugin-dev:create-plugin a plugin with deployment skills, hooks, and an MCP server
```

Claude then walks Ingrid through designing the plugin, creating it and validating it.